**Q: I'm guessing the "top sessions" list in the Zoom plugin's dashboard sample is just the ten sessions that used the most participant-minutes this month. Is that right?**

That's right. In the Minutes Calculation for Billing guide of the partner-built Zoom plugin, `getUsageDashboard()` fills its `topSessions` field by sorting the current month's Video SDK sessions from most participant-minutes to fewest and keeping the first ten:

```javascript
usage.sessions.sort((a, b) => b.participantMinutes - a.participantMinutes).slice(0, 10)
```

The comparator `b.participantMinutes - a.participantMinutes` gives descending order, and `.slice(0, 10)` trims the list to ten entries. Because participant-minutes add up every participant's time in a session, a 30-minute session with 4 participants (120) ranks above a 60-minute session with 1 participant (60).